To record where a Claude Code plugin's code lives, its `plugin.json` manifest can carry an object that pairs a `type` with a `url`, under the key `repository`:

```json
"repository": {"type": "git", "url": "https://github.com/company/devops-plugin.git"}
```

That URL is only a placeholder. Who made the plugin is recorded in a second object with three keys, `name`, `email` and `url`, under `author`. Both object forms come from the "Complete Plugin" example in the manifest reference of the plugin-structure skill, which ships inside the plugin-dev plugin in anthropics/claude-plugins-official.